**Q: We already log bad parts when we find them. What gap is the root-cause-capa skill in Claude for Manufacturing supposed to fill, and why does that stage take us so long?**

The skill covers the step between "we found a bad part" and "we fixed the reason." Logging the defect is the start of that step, and the investigation into its cause is what root-cause-capa handles. The skill calls this slow, expert work, and it gives one reason for the slowness: the evidence sits in four systems that nobody looks at together. Its response is to read sensor history, inspection measurements, maintenance records and prior tickets onto one verified timeline, then check for patterns in code and rank the candidate causes.